**Q: One of our employees owns a plugin of her own, and her newest version is broken. I'm an admin with an API key. Can I roll it back for her with Update Plugin?**

No. The Update Plugin endpoint of the Plugins API, `POST /v1/organizations/plugins/{plugin_id}`, changes the served version of organization-owned Plugins only. A member-owned Plugin cannot be updated there, and the request returns HTTP 403. Holding the credential that the endpoint accepts, an Admin API key with the `write:plugins` scope, does not change this, because the restriction concerns who owns the Plugin. The Plugins API as a whole is available to Claude Enterprise organizations only.